Staff with no specialized financial training are often the ones asked to analyze complex nonprofit documents in assorted formats, and the outcome is slow manual work with room for mistakes. That is how the Patrick J. McGovern Foundation case study for Claude Enterprise describes many grant-making organizations. The step in question, which the study says has no industry-wide standardization, is financial due diligence: examining nonprofit finances before grants are awarded.